**Microsoft Entra application for Claude Code GitHub Actions on Microsoft Foundry**

A Microsoft Entra application gives Claude Code GitHub Actions its identity on Microsoft Foundry. Register the application and add a federated identity credential that trusts tokens GitHub issues to your repository. A user-assigned managed identity works in place of an application, and both have a client ID. Assign the `Foundry User` role on your Foundry resource. Three values are then saved as repository secrets: the client ID (`AZURE_CLIENT_ID`), the tenant ID (`AZURE_TENANT_ID`), and the subscription ID (`AZURE_SUBSCRIPTION_ID`).